# Which beta header to send, and which the C# SDK stopped sending

A beta header opts a Claude API request into a feature that is not yet generally available. Four releases of the Anthropic C# SDK in December 2026 changed which beta values matter.

**To continue a response that hit a limit,** send `resumption-2026-10-08` and enable `resumption`. Support arrived in 13.25.0 (2026-12-22), along with `server_timeout_minutes`, which controls how long the server works on a request. That release also brought `BetaAutoResumeHandler`, a helper for turns that stop early, and resumption of a thread's turn from its token.

**To receive images from MCP (Model Context Protocol) tools,** send `mcp-client-2026-11-21` as a replacement for earlier MCP beta headers. Version 13.23.0 (2026-12-18) added this support. In the beta types, an item of `mcp_tool_result` content can be a text block or an image block, so inspect each item's type before treating it as text.

**To manage telemetry destinations,** use the support outside beta that 13.22.0 (2026-12-16) added. The beta resource stopped sending a beta value by default, lost its deprecated fields and took on the fields of the generally available API. Find `last_error`, `last_error_at` and `last_success_at` under `delivery_health.traces`, and expect `telemetry_destination_id` in place of `id` in the response to a delete.

**To manage plugins and plugin marketplaces,** leave out `ce-plugins-2026-09-01`. Version 13.21.0 (2026-12-14) added both resources outside beta, and the beta methods dropped that header because the API no longer needs it. Callers that stay on the beta methods write an installation setting with update, which was renamed from set, and a setting's target no longer offers the `organization_member` variant.